# Design note: staging per-group Claude Code settings before changing modes

**Context.** Our Claude Enterprise organization runs in `organization` mode and wants to move to `rbac_groups` mode, in which RBAC Groups have their own Claude Code managed settings. We will use the Claude Code Managed Settings API, which is in beta. Group settings are written with `POST /v1/organizations/claude_code/managed_settings/rbac_groups/{rbac_group_id}`.

**Decision 1: write group settings ahead of the switch.** In `organization` mode these writes leave every member's settings untouched until the organization moves to `rbac_groups` mode. That lets us load each group's document in advance without disturbing anyone's work.

**Decision 2: set the default settings explicitly, also ahead of the switch.** Staging has a side effect. As soon as a group has settings, the switch to `rbac_groups` mode stops copying the organization settings into the default settings. Anyone who belongs to no RBAC Group listed in `rbac_group_order`, the ordered list of groups with settings, would then receive no settings at all. Setting the defaults before the switch prevents that gap.

**Decision 3: keep one complete document per group.** The `settings` body parameter is a JSON object holding the whole set of Claude Code managed settings, and each write replaces the stored document. Our repository therefore keeps full documents and never fragments. Each must stay within 1 MiB, counted as compact JSON with Unicode escapes in place of non-ASCII characters.

**Sequence.**

1. Write each group's full document.
2. Set the default settings.
3. Switch to `rbac_groups` mode.